Permission to manage encryption key registrations on Claude Platform on AWS is granted at the account level with `Resource: "*"`, because a workspace ARN has no effect on the IAM actions involved. The request determines which `aws-external-anthropic` action applies:

- `POST /v1/organizations/external_keys` needs `RegisterKey`.
- `GET /v1/organizations/external_keys` needs `ListKeys`.
- `GET /v1/organizations/external_keys/{id}` needs `GetKey`.
- `POST /v1/organizations/external_keys/{id}` needs `UpdateKey`.
- `DELETE /v1/organizations/external_keys/{id}` needs `DisableKey`.

Wherever `{id}` appears, the caller supplies the URL-encoded KMS key ARN.